The Vision page of the Claude Platform docs, `https://platform.claude.com/docs/en/build-with-claude/vision.md`, states the image formats and size limits that an image sent to Claude must fit. It also explains resolution and token cost and includes code examples. PDFs are not its subject. Their handling capabilities, limits and examples have a separate page, PDF Support, at `https://platform.claude.com/docs/en/build-with-claude/pdf-support.md`.